**Reference: `schema_enforcement_failed`**

The value `schema_enforcement_failed` reports, in rare cases, how a Claude API response stopped after a strict tool call went wrong. Strict tools are those whose definitions carry `strict: true`. The trigger is a call that doesn't match its schema, or a call naming a client tool that isn't part of the request. The correct handling is to throw the response away and execute none of the tool calls inside it. The type-safety guarantee of strict tool use applies when the stop reason is `tool_use`.